**`connect_to_server` in the Rust MCP client**

`connect_to_server` starts a Model Context Protocol (MCP) server as a child process for the Rust tutorial client `mcp-client-rust`. If a session already exists, it bails with "Client is already connected to a server". Otherwise it builds a tokio `Command` from the first element of `server_args`, passes the remaining elements as arguments, and wraps the command in `TokioChildProcess`, the child-process stdio transport from the `rmcp` SDK.

```rust
if self.session.is_some() {
    bail!("Client is already connected to a server");
}

let mut command = Command::new(&server_args[0]);
command.args(&server_args[1..]);

let process = TokioChildProcess::new(command)
    .with_context(|| format!("Failed to spawn server process for {:?}", server_args))?;
```